The Opus, Sonnet and Haiku migration guides on Claude Platform are three separate documents, each devoted to a single model. One addresses upgrading to Claude Opus 5.6, another addresses Claude Sonnet 5.6, and the third addresses Claude Haiku 5.5. All three are about arriving at that model from earlier Claude versions. They differ in this respect from the guide for Claude Fable 5.2 and Claude Mythos 5.2, which combines two models.